**`erp-scope.md` in Claude for Manufacturing**

`erp-scope.md` is a reference file of the `onboarding` skill in Claude for Manufacturing, a plugin in Anthropic's claude-plugins-official GitHub repository. The skill loads it in Step 1, once the plant's ERP (enterprise resource planning system) is live or its exports are in hand. The answers gathered from it are written under the `### ERP scope` heading of the `## Plant context` block, which `config-profile.md` describes. Each recorded answer takes the place of a guess that a skill would otherwise have to make on every run.